A breadth pass is a one-shot round in eval hill-climbing, the loop of improving a Claude-powered app against a fixed eval by reading failures, making a change and re-running. In a breadth pass, minimal coverage is drafted in parallel for every dimension that the tuned artifact does not yet cover, and all of the drafts are applied at once. That single round covers more ground than the serial loop would cover in ten rounds.